A freelance frontend developer is adapting a sample app for a client and wants to extend the chat interface pieces it ships with. His first idea is to treat the files under `components/assistant-ui/` as the sample's own code.

The sample is the assistant-ui quickstart for Claude Managed Agents in anthropics/claude-quickstarts, and its `NOTICE.md` points him elsewhere. Those files are assistant-ui copy-in components, third-party code that was added the way any assistant-ui app adds it:

```
npx assistant-ui@latest add thread thread-list ...
```

The notice shows the command in this form, with `...` after `thread` and `thread-list`. It says to regenerate or extend the components with that command rather than treating them as the quickstart's source. So the developer uses `npx assistant-ui@latest add` for this work. The same guidance covers `components/ui/`, `components/icons/`, `hooks/` and `lib/utils.ts`.